**Annotated example: a terminal storyteller on the async Anthropic Python SDK**

This small program prints a story from Claude as the text arrives, then shows the complete message as JSON.

```python
import asyncio
from anthropic import AsyncAnthropic

client = AsyncAnthropic()


async def main() -> None:
    async with client.messages.stream(
        max_tokens=1024,
        messages=[{"role": "user", "content": "Tell a short story about a lighthouse."}],
        model="claude-opus-5-6",
    ) as stream:
        async for text in stream.text_stream:
            print(text, end="", flush=True)
        print()

        message = await stream.get_final_message()
        print(message.to_json())


asyncio.run(main())
```

**The client.** `AsyncAnthropic` is the SDK's asynchronous client. Its calls run inside `async def main()`, which `asyncio.run(main())` executes. A non-streaming request in the same function would be written `message = await client.messages.create(...)`.

**The missing key.** No API key appears in the program. The SDK's default is the `ANTHROPIC_API_KEY` environment variable, so `api_key=os.environ.get("ANTHROPIC_API_KEY")` can be left out. Storing `ANTHROPIC_API_KEY="my-anthropic-api-key"` in a `.env` file used with python-dotenv keeps the key out of source control.

**The `async with` block.** `client.messages.stream(...)` is the streaming helper, used as a context manager. It provides accumulation and SDK-specific events. Looping over `stream.text_stream` supplies the text for the live display.

**The last two lines of the block.** Awaiting `stream.get_final_message()` returns the built-up message, and `message.to_json()` formats it for printing.

**Why the helper suits this program.** The storyteller wants both running text and the final message. The alternative, `client.messages.create(..., stream=True)`, returns just an iterable of stream events and builds no final message object. That saves memory, but the JSON printout would have no ready-made message to draw on.